Zero server replicas after an upgrade, rollback, or restore is expected in one situation with self-hosted Claude Managed Agents: the servers are autoscaled on Kubernetes and were stopped for the operation. A single ordinary run of the server's Helm command won't bring them up. The remedy is running `helm upgrade` twice back to back, first with `--set server.autoscaling.enabled=false --set server.replicas=2` added and afterward without those options.